To show what a lesson builds on, an ELA plan states a Prerequisite: the earlier standard's code and gist, with a single sentence about the knowledge students are assumed to have. Alongside it are SWBAT ("students will be able to") bullets that name specific sub-skills taken from Learning Commons Knowledge Graph learning components, and a one-sentence Big Idea expressing an enduring understanding linked to the text and the unit. The `k12-lesson-plan-creation` skill from Anthropic groups all three under the heading "Learning goal."